`BetaRawContentBlockDelta` is a union of six delta types in the Claude API's beta Messages reference. Its members are:

- `BetaTextDelta`
- `BetaInputJSONDelta`
- `BetaCitationsDelta`
- `BetaThinkingDelta`
- `BetaSignatureDelta`
- `BetaCompactionContentBlockDelta`

A value of this type is any one of the six, so code that handles every content block delta in the beta API has six cases to cover.